An advisor who records client meetings with Zocks likes the finished brief that appears in the Zocks app and wonders why Claude doesn't simply fetch it before a review. The `/pre-meeting` skill in Anthropic's Claude for Financial Advisors plugin explains why: according to the skill, Zocks has no "prep" endpoint.

The Zocks MCP, the connector through which Claude reads Zocks data, exposes only what the skill calls atomized reads: contacts, meetings, per-meeting AI results and insights. It does not expose the finished brief that Zocks's own product UI generates. The skill's instruction to Claude is therefore "Build the picture yourself", so Claude assembles the meeting-notes part of the prep document from those separate reads.